One final result, sent after the tool has finished and containing no other kind of block: that is how an application answers a call whose result has `tool_reference` blocks. Even if the lookup is slow, the two-step pattern of async tools on the Claude Messages API, a `status: "running"` result now and the outcome later, isn't allowed for it. Custom tool search is the typical case of such a call.